The `/plugin` command in Claude Code changed how it asked its uninstall, remove and switch questions in version 2.1.326 (November 16, 2026). Each question became a list. The user moved through it with the arrow keys, answered with Enter, or cancelled with Esc. The keys `y`, `n` and `u` no longer answered these questions.